# Worked Example: Reviewing a Writer's Research Session with Claude

A writer is preparing an article about a small town's former mayor, and accuracy is critical. She asks Claude, Anthropic's AI assistant, for the mayor's years in office and the town's population at the time. The reply looks plausible, so she is ready to paste it into her draft. Her editor reviews the session.

**The request carries risk.** *Hallucinations*, errors in which an AI makes something up, are most likely in a few situations: requests for specific facts, statistics or citations; obscure, niche or very recent topics; real but not widely known people or places; and exact details like dates, names or numbers. This question involves a little-known person, a little-known place, dates and a statistic.

**Plausibility proves little.** Hallucinations are hard to anticipate and hard to catch, since a wrong answer often looks exactly as if it could be the right one. The editor adds that as these errors grow rarer, people often stop bothering to check the AI's work.

**The prompt could be better.** Telling the AI upfront that not knowing is acceptable is one way to reduce hallucinations:

```
It's ok if you don't know. When was this mayor in office, and what
was the town's population then?
```

**A doubtful answer can be reviewed in a new chat.** The writer opens a fresh conversation, supplies the answer, and asks Claude to find errors in it and to confirm that the sources support its statements.

**Critical work needs outside checks.** She cross-references the answer with trusted sources, double-checks each number, date and citation with a skeptical eye, and asks follow-up questions about one figure that sounds off.